Console API keys lost the ability to modify telemetry destinations in a change that Anthropic's Claude changelog announced on December 16, 2026. Under the entry, titled "Console API keys can now only view and test telemetry destinations", such a key is limited to those two actions. Adding a telemetry destination, changing one or deleting one no longer works with a Console API key. Those three operations now go through the Console, an admin sign-in to the ant CLI, or a service account's admin token.